**etoro's internal agents at work**

etoro is a multi-asset social trading and investing platform used by millions of people across 75 countries. In 2026 it put more than 20 of its own agents, built on Claude Code, to work alongside architects, IT operations, DevOps, banking, finance and marketing. Anthropic's customer case study on etoro gives three examples of what these agents did.

The first concerns code ownership. etoro's software architects needed 577 repositories mapped to business domains and owners. Their agent produced the mapping, built a verification program, and then messaged each architect to review the results.

The second concerns requests for new capabilities. When a team asked for a capability that didn't exist yet, the agent shipped it the same day. The first automated monitoring sweep flagged 25 hidden issues before a single user noticed them.

The third concerns how problems in production come to light. Before the agents, etoro learned of production issues through customer reports or manual log checks. The case study reports that agents now watch the logs and every release, and that most of what they find is fixed within hours.

Yoni Assia, etoro's founder and CEO, gave his view of Claude in these words: "We feel Claude has the best taste and decision-making capabilities." The models that etoro's team selected to write most of its new mobile app were Claude Opus 4.6 and Claude Opus 4.8, working through Claude Code, and the case study says that judgment was what set Claude Opus apart for the team.